**Can I try the attach with whichever admin key I have handy, then delete the storage record and redo it properly?**

Don't, because the first successful attach can't be undone that way. In Enterprise Frontier Safeguards (EFS, beta), an External Storage is Anthropic's record of your Google Cloud Storage bucket, and the Claude Console calls it a storage destination. After the first Admin API attach request succeeds, you can't delete that record. From then on, no other Anthropic organization can use the bucket for customer-owned storage.

Saving or creating a workspace in the Claude Console with the bucket selected has the same effect. Before either action, verify that your key or token belongs to the organization whose workspaces will use the bucket, or that you're working in that organization in the Console.